**Who supplies what when a Skill is refined with Claude**

Knowing that test accounts must be excluded from a BigQuery analysis is domain expertise, and it comes from the developer. Working out what an agent needs in its instructions falls to one Claude instance. Exposing what is still missing falls to another instance, which uses the Agent Skill on real work. Because the gaps are seen instead of guessed, revisions follow observed behavior and not assumptions. This division among the developer, the authoring instance (Claude A) and the working instance (Claude B) is why iterative Skill development with Claude works.